**`forceLoginMethod` and `forceLoginGatewayUrl` beside the Enterprise Admin Console**

`forceLoginGatewayUrl` and `forceLoginMethod` are Claude Code managed settings that can conflict with the Enterprise Admin Console. On a computer where developers sign in to an organization managed through the console, remove `forceLoginGatewayUrl` from the managed settings. Also make sure `forceLoginMethod` isn't set to `console` or `gateway`. If either problem remains, Claude Code refuses the sign-in to your organization.